Claude changes the look of a travel itinerary when the prompt uses premium design phrasing. Wording such as "Design this like something a high-end travel agency" or "Make this look like a magazine itinerary" leads Claude to apply sophisticated typography, professional color systems and a polished layout. These choices take the place of the default formatting that the document would otherwise receive.